`metadata` is an optional argument of `anthropic_beta_bedrock_memory_store`, the Anthropic Terraform provider resource that manages a memory store (a named container for agent memories) on Amazon Bedrock. Its type is a map of strings, and the key-value pairs are for the user's own use. Three limits apply: at most 16 pairs, keys of up to 64 characters, and values of up to 512 characters.